**Decision guide: which Smart Reports activity type answers your question**

Smart Reports are aggregate analyses of an organization's usage. In the Compliance API, `GET /v1/compliance/activities` records actions on them under separate types, which you can select with `activity_types[]`. A delegate, below, is a member the organization allows to run reports on a limited scope.

**Did someone open or download a report?** Use `claude_insights_report_viewed` for the default rendering, which identifies no member. Opening the rendering that attributes findings to individual members is a different activity, `claude_insights_report_attribution_viewed`. The optional `admission_arm` on the viewed activity is `"admin"`, `"delegate"`, `"share_recipient"` (a member the report was shared with) or `"unspecified"`.

**Can share recipients open the attributed rendering?** Read `claude_insights_report_sharing_updated`. Beside `report_id`, its required boolean `attributed_view_allowed` gives the answer as it stands after the change.

**Why is an archived report back in the list?** Look for `claude_insights_report_unarchived`. An organization admin, or the delegate who ran the report, restored it to the organization's default report list.

**Which groups or attribute values may a member report on?** Changes appear as `claude_insights_resource_access_updated`. It covers the member's delegated scope, made up of directory groups or values of one directory attribute. An admin set or revoked the scope, or Smart Reports itself, as a system actor, revoked it when the member left the organization.

**Where did a template come from?** `claude_insights_report_template_created` shows an organization admin saving a new template that reports can be started from, identified by a required `template_id` like "itpl_01HX...".

**Where did a template go?** `claude_insights_report_template_deleted` shows an admin permanently deleting it. Reports already started from it are kept.